Two code paths feed the same long conversation in a choir's music-arranging assistant. The mobile client leaves the reasoning level unset, while the newer web client writes out the model's default level on every request. A developer worries that alternating between them makes the conversation miss the cache.

It does not, provided the web client really sends the default. The Claude API treats a model's default value in `output_config.effort` as equivalent to omitting the field, so both clients look the same to prompt caching, the feature that reuses an unchanged request prefix. Pinning the default explicitly carries no cache cost, and the mobile client can adopt the explicit form at any time.

The equivalence covers only the default of the model in use. Moving to a different effort value between requests acts like a change to thinking parameters and invalidates the messages cache.